One value per stack, rather than one per role, has to accompany Anthropic's assume-role calls to the ingest, read, maintenance, media-erasure and verify roles of an Enterprise Frontier Safeguards (EFS) customer-held Amazon S3 bucket. The CloudFormation template builds it from the Anthropic organization ID and, when present, the customer's user profile ID:

```yaml
sts:ExternalId: {"Fn::If": [HasUserProfileId, {"Fn::Sub": "anthropic-efs:${OrganizationId}:${UserProfileId}"}, {"Fn::Sub": "anthropic-efs:${OrganizationId}"}]}
```

Omitting the user profile ID opens the roles to calls made for the entire organization, possibly on behalf of other customers of the same company. The condition key that enforces the value is `sts:ExternalId`.